**Briefing for contributors to copilot-kit-ag-ui**

*Subject.* Anthropic's claude-quickstarts repository contains copilot-kit-ag-ui under `managed-agents/`, a demo that pairs a Claude Managed Agent with a CopilotKit chat interface. A Claude Code skill called `verify` comes with it, described as "Build and drive the copilot-kit-ag-ui demo to verify changes end-to-end."

*Standard of proof.* The skill has Claude build the real server and drive it. A passing `npm run typecheck` does not count as evidence that a change works, and the skill leaves that command to CI.

*For changes to agent registration.* Call `GET /api/copilotkit/info`. It returns the list of registered agents, which is enough to confirm the agent id and class registration. No Anthropic API call is made.

*For changes to the run route.* An agent run begins with `POST /api/copilotkit/agent/financial-assistant/run`. The request carries an AG-UI JSON body with seven top-level fields: `threadId`, `runId`, `messages`, `state`, `tools`, `context` and `forwardedProps`. Every message has `id`, `role` and `content`. The skill's sample body is:

```json
{"threadId":"t1","runId":"r1","messages":[{"id":"m1","role":"user","content":"hi"}],"state":{},"tools":[],"context":[],"forwardedProps":{}}
```

*For changes to the URL that the web app is built with.* The value of `VITE_COPILOT_RUNTIME_URL` is fixed into the web app when it is built. To confirm this, run `VITE_COPILOT_RUNTIME_URL=... npm run build` with the chosen URL, then grep the `web/dist/assets` directory for that URL. Finding it there confirms the build-time baking.